**Does vault masking in Claude Managed Agents extend to tokens the agent obtains at runtime? My plan is a sandbox script that logs in with the stored secret and reuses the token it gets.**

It doesn't. Managed Agents (beta) shows sandbox code a placeholder for the secret stored in the vault, but a token that sandbox code fetches with that secret comes back unredacted. Your script would end up holding the real token in the sandbox.

Move the login step into your own application: fetch the third-party token there, store it in the vault, and pass the vault's ID in `vault_ids` when you create the session or deployment.